Grant writers at a small nonprofit complain that their drafting tool leaves long proposals hanging in the middle of a sentence. No error was thrown, so the developer first suspected the text editor component.

The Claude API response already explains the cutoff. When the `stop_reason` field equals `"max_tokens"`, the output ran into the `max_tokens` limit that the request itself set. There are two remedies: increase `max_tokens`, or use streaming. With the TypeScript SDK, the tool can flag the condition so that a partial proposal is never presented as finished:

```typescript
const response = await client.messages.create({
  model: "claude-opus-5-6",
  max_tokens: 16000,
  messages: [{ role: "user", content: "Draft the full proposal." }],
});

if (response.stop_reason === "max_tokens") {
  console.warn("Output hit the limit: raise max_tokens or use streaming");
}
```

A proposal that Claude completed naturally comes back with `"end_turn"` instead.